All of an architecture practice's Claude traffic leaves through two office gateways with permanent public addresses. The IT lead asks whether requests from anywhere else can be shut out.

An organization IP allowlist does this: it limits the IP addresses that the organization's requests can come from. An organization admin sets it up. Among the security measures for Claude Managed Agents (beta) it is optional, and it is worth considering when two conditions hold. The organization uses the first-party Claude API, and its requests come from fixed public IP addresses that it controls.

The risk is lockout, because any address left off the list can be locked out. Before the admin creates the list, the practice should account for every origin of its requests, including a build server or a remote employee that bypasses the gateways.